**Listing channel activity logs in the Zoom Team Chat API**

Channel activity logs can be listed through two GET endpoints of the Zoom Team Chat API, both summarized as "List channel activity logs". The account-level one includes a channel ID, `/chat/channels/{channelId}/activities`, and its operation ID is `listChannelActivityLogs`. The one tagged Chat Channels is `/chat/activities/channels`, named `listAllChannelActivityLogs`. Separately, performing operations on channels uses `PATCH /chat/channels/events`, named `PerformOperationsOnChannels`. These entries come from `references/team-chat.md`, the endpoint inventory of the Zoom plugin in anthropics/knowledge-work-plugins.